**We run Claude Code through the gateway. Can it send traffic to Claude Platform on AWS, and what happens if an upstream doesn't have the requested model?**

Claude Code 2.1.198 (July 1, 2026) addressed both points. It added Claude Platform on AWS as an upstream provider for the gateway, under the identifier `anthropicAws`. An upstream provider is a service that the gateway sends requests on to.

The release also changed failover. The failover chain is the sequence of upstreams that the gateway moves through, and model-not-found responses began advancing that chain. When one upstream answers that it cannot find the requested model, the gateway therefore moves on to the next entry in the chain.